# Reading One Project Document Through the Compliance API

The Compliance API, part of the Claude API, includes an endpoint named "Get project document content". It returns detailed information about one specific project document, including the text that the document holds. The endpoint uses the GET method:

```
GET /v1/compliance/apps/projects/documents/{document_id}
```

## Addressing the document

Only one value in that path varies. The `document_id` path parameter is a string containing the document's tagged ID, an identifier that begins with a prefix naming the kind of object, as in `claude_proj_doc_abc123`. Although the word `projects` is part of the URL, there is no slot for a project ID. The `documents` segment follows `projects` directly, and the document ID alone selects the document.

## What comes back

A successful response is a JSON object with five top-level fields:

| Field | Type |
|---|---|
| `id` | string |
| `content` | string |
| `created_at` | string (date-time format) |
| `filename` | string |
| `user` | object or null |

Two of these fields describe the document as a person would recognize it. The `filename` string gives its name, such as `design-notes.txt`. The `content` string carries the document's text content. Because the text arrives in the same JSON body as the name, timestamp and creator, a single call to this endpoint gives a caller both the words in a project document and the details about it.

The endpoint fits the case where the caller already has a document ID and wants to see what that one document says.